This sequence fails with a 400 error on the Claude Messages API, even on a model that supports mid-conversation system messages:

```json
[
  {"role": "user", "content": "Draft a haiku."},
  {"role": "assistant", "content": "Rain taps the window..."},
  {"role": "system", "content": "Avoid weather imagery."}
]
```

An ordinary `assistant` reply is not an allowed predecessor. Adding the next `user` turn first and the instruction after it fixes the order. A system message carrying content must directly follow a `user` turn (`tool_result` turns included) or an `assistant` turn that ends in a server tool result.